At a candle company with a Canva Enterprise account, the marketing coordinator wants sale text dropped into the company's standard post layout. A designer renamed one of the layout's fillable slots last week, and now Canva rejects the text.

This is the case that `AUTOFILL_FIELD_NOT_FOUND` covers. According to the Canva Connect API reference in the canva-creator skill of Anthropic's small-business plugin, the code means a template field name mismatch. Autofill, an Enterprise feature, populates a brand template's variable fields and creates a new design. A `POST /autofills` request names each field inside its `data` object:

```
"data": {
  "Headline": { "type": "text", "text": "Summer Sale: 30% off candles" }
}
```

The fix is to fetch the template again and re-read its field labels:

```
GET /brand-templates/{id}
```

The labels appear in `dataset[].label`, with values such as "Headline" or "ProductName".